A Claude Code user's preferred model can be recorded on their claude.ai account under three conditions: the plan is Enterprise, the user is logged in with that claude.ai account, and Claude Code is v2.1.280 or later. Two selections leave the existing record as it was, namely the Default option and the `opusplan` alias. The action that creates the record is saving a default with the `/model` command.